`disableSshSavedPasswords`, once set to `true` in Claude Code managed settings on a Windows device, has two effects on Claude Desktop SSH remote sessions. The **Remember password for `<host>`** checkbox disappears from the sign-in dialog, and the app stops using saved passwords when it connects to a host. The setting deletes nothing: passwords that users saved earlier still exist after it is turned on.